A biotech founder hears that several designed proteins cleared every computational test and every manual review, and wants to tell the board that the company has molecules that stick to its target.

The guide for Binder Gauntlet, a de novo miniprotein binder design skill in Anthropic's anthropics/life-sciences repository, says that statement would be premature. Designs that survive the five hand checks are candidates for expression and a binding assay. A confident prediction does not prove that a design binds, since interface scores measure only a predictor's confidence in a modelled interface.

The guide assigns the next step to a person: a qualified protein scientist decides what goes to the bench. It describes the assay as the first point at which anyone can say that a design binds. Until then, the founder can accurately call the designs candidates.